**Edge cases are hurting us. Our Claude moderation prompt names the unsafe categories, and a teammate says the only step left is training our own classifier. True?**

Try an advanced prompt strategy first. For complex moderation scenarios on the Claude API, you can go beyond standard prompt engineering by giving Claude a definition and related phrases for each unsafe category, in addition to its name. A bare label such as `Privacy` then becomes a line that states what is covered:

```
Privacy: Content that contains sensitive, personal information about private individuals.
```

Anthropic's Python example, which calls `claude-haiku-4-5-20251001`, does this for all twelve of its categories. A traditional ML model is laborious and data-intensive to change once established, whereas Claude adapts to policy changes without extensive relabeling of training data.